A small accounting-software team installed its agent stack, saw it work, and froze all deployments. The lead assumes that some background job inside the cluster rotates the credentials, so nobody plans to touch it for a year.

That assumption is wrong for self-hosted Claude Managed Agents on Kubernetes. The environment key created by the Helm charts, valid for 365 days, is renewed by one thing only: running `helm upgrade` on the `cma-server` chart. Each run stores a new key in the Secret if the current key expires within 60 days. Nothing else renews it.

```bash
helm upgrade cma-server kubernetes/server/chart --namespace cma-server -f cma-server-values.yaml --wait
```

The team therefore needs at least one run, from the top directory of the installed release's archive, in the key's last 60 days. Afterward, `kubectl -n cma rollout restart deployment/cma-dispatcher` makes the dispatcher read the new key.